**Blocked and "Always ask" connector restrictions: the member's view (Claude Enterprise)**

Connector restrictions on Claude Enterprise plans look different by type. A connector blocked for a member's custom role doesn't appear in their connector menu. A blocked tool on a visible connector is grayed out in connector settings with the message "This tool is not enabled for your role. Contact your administrator." A tool capped at "Always ask" still works and shows a lock icon, and Claude asks before each call in chats and in tasks the member starts. Role restrictions affect members whose role is "Custom."